A lab technician named Tomasz wants Claude to run a cleanup script directly against instrument logs on the department's `Z:\` drive. He uses Claude Desktop on third-party (3P) on Windows and wonders whether scripts can run on a network location at all.

They can, provided the drive was mapped and reachable when the sandbox started. The sandbox is the VM in which the agent runs code. In that case it mounts the attached network folder alongside local folders, and both file tools and shell commands work there. Tomasz should have the drive mapped and online before the sandbox starts, then attach the folder through the folder picker. There is one exception: shell commands never reach an attached folder that sits below a DFS link. A network folder kept offline through Windows Offline Files should not be attached for tasks.